**No tag values anywhere in my report**

*We tagged our projects, yet my Python script finds no tag value on any row from the Usage and Cost Analytics API. What should I look at?*

Look at the grouping first. In reports by project and project tag (beta, header `analytics-usage-cost-2026-08-24`), `tags` is `null` on each row unless the request groups by a tag. Python shows this as `None`, Ruby and Go as `nil`, and Java as `Optional.empty()`. C# and Go name the field `Tags`.

If you already group by a tag, check the spelling your script uses for the lookup. Rows show the tag key as it's stored, so code that reads it under a different spelling finds nothing. Print one row and copy the key exactly as it appears there.